present-retail-data is a skill included in Ask Vazen, a plugin in the Claude marketplace for conversational analytics on Vazen retail data. It sets how to present retail figures. Its scope covers money, percentages, shares and counts, along with chart colours and layout, and naming where the figures came from. According to its description, the skill is for use whenever an answer reports sales, space, share or shopper figures.